Hard requirements on where vulnerability data, asset metadata, and environment context go, and on who can reach them, shaped how one security vendor for Fortune 500 and Global 2000 enterprises connects to Claude. That vendor, Kai, decided on Amazon Bedrock. Its CTO, Damiano Bolzoni, who regards the access path as a security decision of its own, said: "Bedrock gave us the access controls, monitoring, and compliance framework that made autonomous execution at enterprise scale something our customers could approve, not just evaluate."